A site reliability engineer has no time to watch spending dashboards. He usually hears about a cost jump late, then has to work out by hand what caused it and which colleague can fix it.

On Pelanor's FinOps platform for cloud costs, nobody has to ask first. According to Anthropic's Pelanor case study, Claude automatically monitors for cost anomalies, meaning unusual changes in spending, and generates detailed explanations without being asked. When costs spike, customers receive clear reports that explain exactly what happened, why it happened and who to contact. The case study says this eliminates the need for manual root cause analysis. The monitoring comes in addition to the platform's conversational question answering. Pelanor has used Claude 3 Opus and later releases, including Claude 4 Opus.